In a crowded workshop room where everyone shares one wireless network, a product manager learning to code ran a program and was told that too many requests had been made. She wondered whether she had broken something.

Her code didn't need changing. The README for the building-blocks code-along, in Anthropic's cwc-workshops repository of Code with Claude materials, lists being rate limited on shared wifi among the things that can stop a program, and its advice is short: wait ten seconds and run it again. If the step was tool search, for example, she pauses for ten seconds and repeats the command:

```bash
python 03_tool_search.py
```

Losing a little time isn't a problem for the session either. Every one of the six steps stands alone, so she can skip to the next file whenever she likes.